**Claude Platform + our own key: who, where, and what's the catch?**

*Three answers, please. I have a planning meeting in ten minutes.*

The feature is customer-managed encryption keys (CMEK), in which Anthropic encrypts certain data at rest with a key you control. On Claude Platform:

- **Who:** the person doing the setup needs the Organization Admin role.
- **Where:** the key can sit in AWS KMS, Google Cloud KMS, or Azure Key Vault.
- **The catch:** a workspace that has a key must retain data.

Bring two more points to the meeting. Your Anthropic account team turns CMEK on for eligible organizations, and an attached key can't be removed or replaced. Claude Platform on AWS differs: it uses AWS KMS and the Admin role.